A JWT-SVID, the signed JWT that carries a workload's SPIFFE ID, is the first thing to test when setting up SPIFFE federation with the Claude API. Fetch one and decode it before integrating the Anthropic SDK. Its `iss` should equal the OIDC Discovery Provider URL you registered, `sub` should be the workload's SPIFFE ID, and `aud` should contain `https://api.anthropic.com`. Run the SDK sample after those checks pass. SPIRE users fetch from SPIRE Agent; with another SPIFFE implementation, use its CLI or Workload API client and decode the payload identically.